Memory, questions, inferences and a financial overview are the themes in the names of eight tools from a personal finance plugin for Claude. Three names concern memory: `knowledge__remember`, `knowledge__forget` and `knowledge__recall_history`. Three concern questions: `knowledge__get_pending_questions`, `knowledge__defer_question` and `knowledge__show_question_ui`. The remaining two are `knowledge__confirm_or_reject_inference` and `knowledge__get_financial_context_and_overview`. Together they are the knowledge group of Era Context, as listed in the Claude marketplace.